**Reference card: which field of the Console agent builder holds what**

An agent definition in Claude Managed Agents (beta) has four fields, and the agent builder in the Claude Console walks a developer through each one. The table matches a developer's intention to the field that serves it.

| The developer wants to | Field | What happens there |
| --- | --- | --- |
| Choose the model and write its instructions | Model and system prompt | A model is picked, and the prompt is written in a full-width editor. |
| Connect the agent to a remote MCP server | MCP servers | The server is added by URL, and the agent is authenticated to act on the developer's behalf. |
| Widen what the agent can do | Tools | Capabilities come from a pre-built agent toolset and from MCP tools. |
| Reuse a skill | Skills | Anthropic skills or custom skills are attached from the organization's library. |

Two of the fields mention MCP, which makes them easy to confuse. MCP servers is the place for the connection itself, meaning the remote server's URL and the authentication step. Tools is the place where the agent's capabilities are extended, and MCP tools are one of its two sources alongside the pre-built agent toolset.

Tools and Skills are also separate. A developer who looks under Tools for a custom skill that a colleague wrote is in the wrong field, because skills of both kinds, Anthropic's and the organization's own, are attached under Skills.

Suppose a developer holds three things: a paragraph of instructions, an MCP server address and the name of an in-house skill. The paragraph goes in the prompt editor, the address goes under MCP servers, and the skill is attached under Skills.